`client_tool_results` and `server_tool_results` share one shape in the Anthropic Terraform provider's `anthropic_beta_bedrock_agent` resource, a Managed Agents agent on Amazon Bedrock. Both sit under `web_fetch.url_sources` and select the tool results that contribute URLs `web_fetch` may fetch: custom tools for the first, `web_search` and `web_fetch` for the second. Each expresses its choice through four optional nested attributes, named `all`, `except`, `none` and `only`.

```terraform
url_sources = {
  client_tool_results = { all = {} }
  server_tool_results = { none = {} }
}
```